**Q: I want one Claude agent to farm out pieces of a job to other agents and then pull everything together. Is there a worked example of that?**

Yes. The Claude Cookbook recipe "Multiagent: coordinate a specialist team," published May 3, 2026, demonstrates the multi-agent coordinator pattern in Claude Managed Agents. You give one agent, the coordinator, a `multiagent` config that holds its roster of specialist subagents. The coordinator decides the order in which they work and then writes the final deliverable itself.

In the recipe, the coordinator runs a web-search researcher, a librarian that reads a case-study library, and a rules-based pricing modeler, and it assembles their results into a sales proposal. The `multiagent` config is part of the Managed Agents beta.